People looking on Discord for the group that maintains the Model Context Protocol's official Skills extension have one channel name to find. The group is the Skills Over MCP Working Group, whose current work centers on implementation support, interoperability and evolution of the published extension. On Discord, its channel is called #skills-over-mcp-wg.